**Our Claude app marks pull requests as "risky" or "safe," and my eval prints one pass-rate. Enough?**

Not for a classification task with labeled positive and negative cases. The natural metric family there is the confusion matrix, which crosses the true label with the predicted label. Report five separate numbers:

- **Overall accuracy:** the share of all cases labeled correctly.
- **Precision:** of the pull requests flagged risky, the share that really were.
- **Recall:** of the truly risky ones, the share that were flagged.
- **Specificity:** of the truly safe ones, the share left unflagged.
- **False-positive rate:** of the truly safe ones, the share wrongly flagged.

Accuracy stays in the report, but as one number among five. By itself it can hide a variant that traded recall for precision or shifted the false-positive rate.